**The `compaction` entry in `usage.iterations`**

An entry named `compaction` appears in `usage.iterations` when the Claude Messages API runs a summarization call for on-demand compaction, the beta feature enabled by the `compact-2026-09-04` header. It records the usage of the call in which Claude wrote the summary. Billing and rate limits treat that call the same way as any other request. The signed `compaction` block that comes back can then be included in later requests, and including it brings no additional compaction cost.